**If I link my Anthropic billing in Railway, does that cover everything, Railway's own plan included?**

No. Linked billing in Railway, a beta feature open to Claude Platform organizations that Anthropic bills directly, covers the Claude usage in Railway. Any subscription that Railway charges is billed separately. For the Claude usage itself, you have two ways to pay: draw on an existing Anthropic commitment, or pay as you go. One further limit applies, according to Railway's Claude Marketplace listing: some credits can't be used toward that usage.